A monitoring tool for an agricultural marketplace prints "organization does not exist" whenever its request for Anthropic's signed access records returns `404`. The message misled the team when a real organization triggered it.

On the Access Transparency transparency log endpoints (beta, Compliance API), `404` has several causes. The request may carry no key, or a key that is neither a Compliance Access Key nor a Console Admin API key. A valid key also gets it when it has no log to read or the requested position is not available.

The response deliberately looks the same for an organization outside the key's scope, a nonexistent organization, and one whose log has not been created yet. A log is created when the first event is recorded after enablement. The tool should check the key type, scope and requested position, and word its message more broadly.